**Q: New to Linux here. Someone said my Claude Code install might have a "musl vs glibc" problem. How do I tell which one my machine has?**

Both are implementations of the C library (libc) that Linux programs load, and the Claude Code binary has to match the one on your system. One command identifies it:

```bash
ldd --version 2>&1 | head -1
```

Read the single line it prints. If it mentions `GNU libc` or `GLIBC`, your system uses glibc. If the word `musl` appears, your system uses musl.

Run this check when Claude Code reports missing shared libraries such as `ld-linux-x86-64.so.2` or `ld-linux-aarch64.so.1` after installation, because those errors can mean the installer fetched the binary variant for the other libc.